To decide whether a long style guide is worth including, a developer at a greeting-card company compared how much text the verse-writing agent reads with and without it. The single input number barely moved, and the developer concluded that the guide hardly counts.

That number is partial. A Claude Managed Agents (beta) session reports tokens in four `usage` fields:

```json
{
  "input_tokens": 5000,
  "output_tokens": 3200,
  "cache_read_input_tokens": 20000,
  "cache_creation": {
    "ephemeral_5m_input_tokens": 2000,
    "ephemeral_1h_input_tokens": 0
  }
}
```

`input_tokens` is uncached input across all model calls in the session. `cache_read_input_tokens` counts tokens read from the prompt cache, and `cache_creation` holds cache-creation tokens broken down by cache lifetime. `output_tokens` is total output across all model calls. Because `input_tokens` leaves out cached input, a fair comparison of the two setups records all four fields.